**Claude wrote a lovely email for me on my Android phone, but I get no option to send it over to my mail app. I assume I forgot to grant an email permission somewhere?**

A missing permission isn't the cause, because messages and email in Claude for Android need none. Claude passes the draft along through Android's sharing system. When the sharing options are absent, begin with the destination: check that you have messaging and email apps on the phone and that you've finished setting them up. If they're in place and the options still don't show, clear the Claude for Android cache from your device settings. Go to your app settings, pick "Claude," open "Storage & cache," and tap "Clear cache."